A game studio's build engineer, Tomasz, has two ideas for his Claude Code plugin. One is an action that teammates start deliberately whenever they want it. The other is a long job with many steps that should proceed without anyone guiding each one. He wonders whether both belong in the same kind of component.

They don't, according to the agent-development skill in Anthropic's plugin-dev toolkit (GitHub repository anthropics/claude-plugins-official). The skill defines agents as "autonomous subprocesses that handle complex, multi-step tasks independently", and it draws the line this way: "Agents are FOR autonomous work, commands are FOR user-initiated actions".

By that rule, the action that teammates start themselves fits a command, which the toolkit's separate command-development skill covers as slash commands. The long, independent job fits an agent, written as a Markdown file with YAML frontmatter.